Beyond flight, seat and hotel tools, one travel plugin for Claude lists eight more. Three of them are `explore_destinations`, `find_places` and `recent_deals`. The other five are watch tools, named `watch_list`, `watch_details`, `watch_change`, `watch_stop` and `check_my_watches`. This set belongs to SlickTrip, the Claude marketplace plugin that keeps checking travel prices and emails or texts the user when one drops.